The escalation-flagger skill in Anthropic's claude-for-legal commercial-legal plugin lists three things it does not do. It does not approve anything; it routes. It does not decide between the options, since its draft includes a recommendation but the approver makes the decision. It also does not send the escalation message: the skill drafts it, and the lawyer sends it after reading.